An observability engineer at a logistics company, Anil Chua, has two questions for his dashboards. He wants each traced model request to show its effort level, and he wants to see where a developer's managed settings came from.

Claude Code 2.1.274 extended its OpenTelemetry (OTel) output to cover both. The `claude_code.llm_request` trace span gained an `effort` attribute, matching the one on the `api_request` event, so his traces and events now carry the same value.

For the second question, a new event named `claude_code.managed_settings_resolved` reports the managed-settings sources and the policy helper state. If Anil also wants the redacted settings and their digests in that event, he turns them on with an environment variable:

```bash
export OTEL_LOG_MANAGED_SETTINGS=1
```